**Setting a conversation ID without losing other tracing settings in Python**

To tag a Claude request with an OpenTelemetry conversation ID while keeping the client's tracer provider and content mode, unpack the current settings first and add the ID after them:

```python
# provider is an OpenTelemetry TracerProvider
client = Anthropic(
    open_telemetry={"tracer_provider": provider, "traces": {"content_mode": "content"}}
)

message = client.with_options(
    open_telemetry={**client.open_telemetry, "conversation_id": "conv_42"}
).messages.create(
    model="claude-opus-5-6",
    max_tokens=1024,
    messages=[{"role": "user", "content": "Hello, Claude"}],
)
```

The `**client.open_telemetry` part is needed because of how the Anthropic Python SDK's `with_options()` works: it hands back a copy of the client and swaps out the entire `open_telemetry` value.